# How to use a limit reset in Claude

A limit reset is an occasional offer for eligible Claude plans that restores usage on the account. These steps work in Claude on the web, Claude Desktop and Claude Mobile.

**Before you click**

Check two things first. An unused reset expires on the day and time listed on the offer, and if yours has an expiry, the date appears in Settings > Usage (claude.ai/settings/usage). A reset also can't be undone once it has been used, so make sure that this is the moment you want it.

**Steps**

1. Open Settings > Usage in Claude on the web, Claude Desktop or Claude Mobile.
2. Find the **Limit resets** section and click "Reset for free".
3. Click "Reset for free" a second time to confirm.

**Another place to find the button**

When you reach a usage limit, Claude shows a message about it, and that message carries the same "Reset for free" button. You can use the reset from there.

Reaching a limit isn't a requirement, though. A limit reset can be used while you still have usage left, and the Settings > Usage route lets you do that without waiting for the limit message to appear.